**Which kinds of prompts should I put in a test suite if I want to see Claude reach for the code execution tool?**

Pick requests that benefit from computation or file handling. With the code execution tool in a Messages API request, a supported model such as `claude-opus-5-6` runs code for four groups of tasks:

- Non-trivial math: large numbers, many steps, or results where precision matters.
- Data analysis, file parsing, or visualization, such as charting an uploaded CSV.
- Algorithm execution or simulation.
- Explicit requests that say "run," "compute," or "execute."

Add a few contrast cases as well, since simple arithmetic, factual questions, and simple unit conversions get a direct answer with no code. To verify the outcome, look for `server_tool_use` blocks in the response, which hold the commands Claude ran.